The `issuer` field in the authorization server's metadata becomes the tunnel hostname of that server's route, such as `https://auth.abc123.tunnel.anthropic.com`, when you publish split metadata. Split metadata is the Claude Enterprise MCP tunnel method in which the OAuth documents list one hostname for browsers and a tunnel hostname for Claude. Check each other application that validates `issuer`. Where the authorization server writes `issuer` into its tokens, configure the MCP server to accept the old value as well as the new one.